**Is passing my API key as a command-line argument still the way to go?**

*My old scripts hand the key to `ant` as a flag value, right on the command line. A teammate says that's frowned on now. What changed, and what do I use instead?*

Your teammate is right. Version 1.27.0 of the Anthropic CLI (`ant`), released 2026-08-26, deprecated the flags that pass credentials as command-line arguments (argv). The same release added two flags for supplying the credential through standard input:

- `--api-key-stdin` for an API key
- `--auth-token-stdin` for an auth token

Move your scripts to the flag that matches your credential type. Both flags need version 1.27.0 or later, so check the CLI version on every machine that runs the scripts.